A developer who stores configuration in a dotfiles folder links her plugin's `hooks/hooks.json` to it. The plugin lives in a local marketplace, and Claude Code now reports a full file path she never declared:

```text
hooks path escapes plugin directory: /home/user/my-marketplace/my-plugin/hooks/hooks.json — it resolves to /home/user/dotfiles/hooks.json, outside the plugin directory and its marketplace directory
```

When this message gives the full path of one of a marketplace plugin's own files, Claude Code skipped that file. It skips a file it can't confirm is inside the plugin, or inside the marketplace when the plugin is in a local marketplace. The component name identifies the file:

* `hooks` stands for `hooks/hooks.json`.
* `monitors` stands for `monitors/monitors.json`.
* `skills` stands for a `SKILL.md` at the plugin root.

The rest of her plugin still loads. Replacing the symlink with a copy of its target fixes the error.